**Q: Is it true that in the single-agent-loop-kit support-desk example, only the prompt stopped an ineligible return from being created?**

True, as of the 2026-10-08 audit. The plan in anthropics/single-agent-loop-kit found that the returns hard limit, "NEVER create a return unless eligible" (`returns.md:15`), was enforced by the prompt alone. `backend.create_return` did not check eligibility (`backend.py:154-155`), so the plan called for moving the limit into the tool.

It made two further points about the returns prompt. The list of return reasons (`returns.md:18-19`) belongs in the tool schema as an enum. The "Remy" persona and the forced greeting (`returns.md:1-2`) should be dropped when returns is folded into the main agent.